# Hypothetical incident review: the backup route that failed three ways

**Setup.** A Python service on the Claude Messages API used Claude Opus 5.5 as its backup model. An engineer repointed only that fallback path, assuming a secondary route needed no migration review:

```python
model = "claude-opus-5-5"  # Before
model = "claude-fable-5-2"  # After
```

The differences between the two models apply to a fallback path just as they apply to main traffic, and three of them surfaced in staging.

**Finding 1: every request was rejected.** The workspace ran Claude Opus 5.5 under legacy zero data retention (Legacy ZDR). Claude Fable 5.2 needs 30-day data retention, and Legacy ZDR doesn't cover it unless Anthropic expressly authorizes that. On the Claude API, each call came back as a 400 `invalid_request_error`. The remedy belongs before the switch: enable 30-day retention for a workspace, or contact the Anthropic account team.

**Finding 2: long conversations failed midway.** The service rewrote its `system` prompt between turns while continuing to return thinking blocks. Claude Fable 5.2 applies a prefix check to each request. That check fails when `system`, `tools` or earlier messages change mid-conversation and thinking blocks are then sent back, and the request receives a 400 error. Code arriving from Claude Opus 5.5 should be tested for such edits ahead of the move.

**Finding 3: successful calls had different cost and latency.** No request set `effort`, the parameter that controls how deeply the model thinks. Claude Opus 5.5 falls back to `medium` and Claude Fable 5.2 to `high`, so each call ran one level higher with no error to flag it. The team now sets `effort` explicitly and repeats its effort sweep on its own evals.